The on-call engineer for a parcel-tracking chatbot is writing a runbook entry titled "400 after turning on conversation reuse." The recent change added a request-level `cache_control` field, which enables automatic prompt caching in the Claude Messages API.

Three causes belong in the entry:

1. The last block has its own explicit `cache_control` with a different TTL (cache lifetime), such as `{ "type": "ephemeral", "ttl": "1h" }` against a default 5-minute top-level field. Matching the TTLs removes the conflict.
2. The request already holds 4 explicit block-level breakpoints. The automatic breakpoint needs one of the 4 slots, so one explicit marker has to go.
3. The request targets Amazon Bedrock (`bedrock-runtime`), which lacks automatic caching. Explicit breakpoints replace the top-level field there.

A last block whose explicit marker has the same TTL is not a cause, since automatic caching is then a no-op.